**Registering people for a Zoom meeting**

Bulk registration for a meeting goes through `POST /meetings/{meetingId}/batch_registrants`, whose operation ID is `addBatchRegistrants`. Adding a registrant otherwise uses `POST /meetings/{meetingId}/registrants` (`meetingRegistrantCreate`), and a `GET` on that path lists them (`meetingRegistrants`). To look up or remove one person, an app targets `/meetings/{meetingId}/registrants/{registrantId}` with `GET` (`meetingRegistrantGet`) or `DELETE` (`meetingregistrantdelete`). These five operations belong to the Zoom Meetings API as documented in the REST API reference of the Zoom plugin for Claude, in the anthropics/knowledge-work-plugins repository.